A ticket arrives at an API-testing service with a screenshot reading **This invitation has expired**. The customer's engineer had forwarded a link to the company's director, who was in meetings all afternoon.

The message comes from Anthropic's Verification Portal. The link was an enrollment link, created through the Claude API so the customer could connect its user profile to its Anthropic organization. Such links last about an hour, until `expires_at`. When that time passes before an admin or owner has opened the link and logged in, the portal shows the expiry message and directs the person to request another link from the platform.

The request therefore lands with the API-testing service. It calls `POST /v1/user_profiles/{id}/action_urls` again with `action.type` set to `enroll_end_user`, which returns a fresh link, ideally when the director is ready to log in.